**I suspect a repo overview written by Claude won't cover everything in our legacy system. Am I being too pessimistic?**

Your suspicion matches Anthropic's guidance. Its article "The path to an AI-native SDLC" (software development lifecycle) suggests having Claude draft a map, meaning an overview of the code's areas, build and test steps, conventions and common problems, for modern apps. It warns that such a map may not be enough for legacy apps and monorepos. For those, the advice is to keep current documentation, both technical and non-technical, in a place Claude can access, such as a wiki. That material can include API documentation, business rules and logic, and descriptions of how key workflows run.